**`stop_reason`, `stop_details` and `session.error`**

`stop_reason` is the field that an existing Claude Managed Agents (beta) client may read to spot a model refusal or a failed turn. Sessions with async tools, in which the agent keeps working while tool calls run, call for two additional checks: read `stop_details` on idle events, and read `session.error` events. Java and PHP name the fields `stopReason` and `stopDetails`, while C# and Go use `StopReason` and `StopDetails`.